**Q: Need the full rate card for Claude Haiku 4.5, caching and batch included.**

All prices are per million tokens (MTok):

| Item | Claude Haiku 4.5 price |
| :-- | :-- |
| Input | $1 / MTok |
| Output | $5 / MTok |
| 5-minute cache write | $1.25 / MTok |
| 1-hour cache write | $2 / MTok |
| Cache read | $0.10 / MTok |
| Batch API | 50% discount on input and output |

As a worked example, 2 million input tokens and 1 million output tokens cost $7 at the base rates and $3.50 through the Batch API. The cache read figure applies to Claude Haiku 4.5 specifically, since prompt caching read prices differ from one Claude model to another.